Every time the library's catalogue team adds a capability to their server, Kenji edits a hard-coded array of names in his Rust chatbot and rebuilds it. Twice the array has drifted out of date.

A Model Context Protocol (MCP) server advertises its own tools, so the client can ask for them. With the rmcp crate, `session.list_all_tools().await` returns all tools that the connected server advertises, where `session` is the active MCP connection returned by `serve_with_lifecycle`. Each tool carries its name in `tool.name`:

```rust
let rmcp_tools = session
    .list_all_tools()
    .await
    .context("Unable to list tools from server")?;

let tool_names: Vec<String> = rmcp_tools
    .iter()
    .map(|tool| tool.name.to_string())
    .collect();
```

The Rust client in the official MCP tutorial (version 2026-07-28) makes this call right after connecting. It reads the Anthropic API key only when a model request is sent, so Kenji can list tools without one.